**Troubleshooting: My Claude Agent Finishes Tasks Inconsistently and Is Hard to Test**

*Symptom.* An application built on the Claude API gives Claude a few tools and a goal. Some runs succeed and others don't, and the team struggles to write evaluations for it.

*Cause.* Both problems are known downsides of the agent architecture. In an agent, Claude is handed a set of basic tools and must devise its own plan for using them, because the developer doesn't know exactly which tasks will come in and needs an adaptive system. Compared with a workflow, which is a predefined series of calls to Claude, an agent behaves less predictably and completes tasks successfully at a lower rate. It is also more challenging to instrument, test and evaluate, since you often don't know what series of steps it will execute.

*Diagnosis.* Try writing down the steps that a successful run needs. If you can list the exact sequence, the task probably doesn't require an agent.

*Fix.* Rebuild the feature as a workflow:

1. Split the large task into much smaller, more specific subtasks.
2. Give each subtask its own step, so that Claude concentrates on one area at a time. This focus generally raises accuracy.
3. Test each step. Evaluation is far easier here because you know every step that runs.

*When to keep the agent.* The general advice is to use workflows where possible and agents only where they are truly required, because users want consistent results more than an impressive architecture. Keep the agent if the incoming tasks really can't be known ahead of time.